To accept a JWT only when its `sub` begins with `repo:acme-corp/` and its `ref` is one of two listed values, a Claude Platform Workload Identity Federation rule can use Common Expression Language (CEL):

```text
claims.sub.startsWith("repo:acme-corp/") && claims.ref in ["refs/heads/main", "refs/heads/release"]
```

Here `claims` is the only variable available. It exposes every decoded claim as a map, and nested objects appear as maps within it. The expression goes in the rule's `condition` matcher, which passes only on a `true` result.